Provenance, in Anthropic's Claude Science, means the record of how a result was made. Artifacts created there, such as figures, tables and notebooks, include the exact code behind them and the environment in which that code ran. Anthropic says the record is designed to let anyone on a team reproduce a result months later, and to let it be edited or defended as well.